**Memory stores with the `ant` CLI self-hosted worker: supported, or do I need an SDK?**

They're supported. For self-hosted Claude Managed Agents sandboxes (beta), memory stores work with the `ant` CLI worker as well as with the SDK workers, so memory alone is no reason to leave the CLI.

What differs is control over syncing. The `ant` CLI worker runs memory stores with the default sync settings. The Python, TypeScript, and Go SDK workers make sync configurable. Stay with the CLI if the defaults suit you, and move to one of those three SDK workers when you need to adjust how memory stores sync.